**Native messaging host location for Google Chrome**

`com.anthropic.claude_code_browser_extension.json` is the native messaging host configuration file that Claude Code installs for its Chrome integration. For Google Chrome, look here:

```text
macOS:   ~/Library/Application Support/Google/Chrome/NativeMessagingHosts/com.anthropic.claude_code_browser_extension.json
Linux:   ~/.config/google-chrome/NativeMessagingHosts/com.anthropic.claude_code_browser_extension.json
Windows: HKCU\Software\Google\Chrome\NativeMessagingHosts\
```

The Windows entry is a key to check in the Windows Registry. Confirm the file is present when the Claude in Chrome extension still won't connect after you have selected "Reconnect extension" in `/chrome` and restarted both Claude Code and Chrome.